A developer of an astronomy-club newsletter tool worries about a race. Her Claude Managed Agents (beta) agent uses dynamic workflows to summarise hundreds of member observing logs in a workflow run. When the run ends, the server sends the agent an ending notice and the agent takes a turn on it. Could the session report that it is finished in the gap before the agent has seen that notice?

An `end_turn` idle cannot arrive in that gap. The session emits no `session.status_idle` with `stop_reason` `end_turn` until the agent has read the notice, which makes the first such idle with no run open a usable completion signal. Idles her own request causes, such as an interrupt, are excluded.

The guarantee covers only that stop reason. An idle with `requires_action`, `budget_reached` or `retries_exhausted` says nothing about whether the notice was read, so her tool does not publish on any of them.